The ZipRecruiter plugin for Claude lets a user apply for a job right in the chat. To do so, the user signs in to a ZipRecruiter account or creates one. One case works differently: when a job is hosted on a company's website, the user finishes the application on that company's site instead of in the conversation with Claude.